**Can I make Claude ask before every single fetch?**

*So, we opened public web pages in Claude Desktop on third-party (3P), and Claude now opens some of them with no prompt at all. I'd prefer that users approve each one without losing the tool.*

Set `WebFetch` to `"ask"` in the `builtinToolPolicy` key. Claude then asks before every fetch made with Web Fetch, the built-in tool that retrieves the contents of a URL.

Without that setting, the `allowedEgressHosts` entry for public web pages lets Web Fetch in the Claude tab open some pages without a question, such as a page whose address the user gave or one that Web Search found.